"None → Completed" and "example.com → None" look like bugs in the before-and-after table that a brewery's developer emails to the IT contractor. The table prints each Claude security control's present value next to the recommended one.

The empty sides are legitimate. In the Security posture response of Claude Platform's Compliance API (`GET /v1/compliance/organizations/{organization_id}/security_posture`), `current_value` is `null` on a manual control, and also on any control for which no value was read. `desired_state`, the recommended value, is `null` when there is none for the organization. Two abridged example controls show each side:

```json
[
  {"id": "oauth_conditional_access", "status": "not_attested",
   "current_value": null, "desired_state": "Completed"},
  {"id": "allowed_invite_domains", "status": "descriptive",
   "current_value": "example.com", "desired_state": null}
]
```

The template can print "no value" for the first and "no recommendation" for the second. A `null` `current_value` alone does not tell a manual control from an unread value.